**Thinking was requested, but Claude Opus 4.5 didn't think**

When a Claude API request to Claude Opus 4.5 or Claude Haiku 4.5 turns thinking on and is served without it, the last message is worth checking. If its role is `assistant`, the API handles the request with thinking off. The same request sent to a Claude 4.6 or later model, or to Claude Mythos Preview, would be rejected. The technique at issue is called prefill.